**Migration to AWS plugin: how many phases, and in what order?**

There are five. The Migration to AWS plugin, listed in the Claude plugin marketplace on claude.com, structures a move from Google Cloud Platform (GCP) to Amazon Web Services in this order:

1. Discover
2. Clarify
3. Design
4. Estimate
5. Execute

The sequence starts with an inventory of GCP resources and the gathering of requirements. It then maps services to AWS, projects monthly costs, and ends with an implementation timeline. Design comes before Estimate, so the service mapping is in place when the costs are projected.